`Workspace not trusted` is an error that the Claude Code command `claude remote-control` exits with. It appears when two conditions meet: the directory hasn't been trusted yet, and the command's standard input or standard output isn't a terminal. In that case the command has no way to ask its usual `Trust <directory>? [y/N]` question, so it stops without starting Remote Control.